**Addressed to whom, from which identity, in which tenant**

An Entra token from an AKS (Azure Kubernetes Service) pod using Entra Workload Identity is tested on three questions when it is exchanged for Claude API access. Whom is it addressed to? For v2.0 tokens, the `aud` claim is the audience app registration's client ID, a GUID, and that exact value goes in `match.audience`. Which identity does it represent? The managed identity's object ID belongs in `match.claims.oid`. Which tenant issued it? The tenant ID belongs in `match.claims.tid`. Together they make up the `match` block of the Anthropic federation rule.